**One display option removes HIPAA eligibility from thinking**

Both HIPAA readiness and zero data retention (ZDR) allow Claude to think in a Messages API request, through the `thinking` parameter or adaptive thinking. A single variant breaks the pattern. It stays eligible under Legacy ZDR and the beta Enterprise Frontier Safeguards ZDR, yet a HIPAA-enabled organization that sends its beta header, `thinking-display-titles-2026-12-01`, gets a 400 error. That variant is thinking titles, selected with `display: "titles"`.